**Three project tags plus three chat and session tags is one too many**

Six tags exceed the allowance even when they are split evenly between two kinds. In a usage or cost request to Claude Platform's beta Usage and Cost Analytics API (header `analytics-usage-cost-2026-08-24`), tags on projects and tags that members add to chats and sessions share a single limit of five, and breaking it returns a `400` error. The API's separate five-dimension limit ignores both kinds. The group-by values in question are `tags.claude_project[<key>]` and `tags.claude_apps[<key>]`, sent in `group_by`.